Claude Code Action, the Claude Code action for GitHub pull requests and issues, has a feature called intelligent mode detection. The action reads the workflow context and automatically selects the appropriate execution mode, with no configuration needed. The contexts it distinguishes are responding to @claude mentions, responding to issue assignments, and executing automation tasks that come with explicit prompts.